To build a "replay the typing" feature, the developer of a poetry-workshop app fetches a finished session's history from Claude Managed Agents, hoping to animate each fragment by its timestamp. The history holds whole messages and no fragments.

Those fragments belong to live previews, which a connection requests with `event_deltas[]`. The two preview events, `event_start` and `event_delta`, are stream-only and never appear in `GET /v1/sessions/{id}/events`. They also lack an `id` or `processed_at` of their own; the only identifier they carry is the `id` of the event they preview.

Their names are unusual as well. Managed Agents event types follow a `{domain}.{action}` convention, as in `agent.message` or `session.status_idle`, and this pair is the one exception. For past sessions, the app can work from the buffered `agent.message` events that polling returns.